pandas, numpy, scipy, scikit-learn and statsmodels are the data science libraries pre-installed in the container of the Claude API's code execution tool, the sandbox where Claude runs Python 3.11 on Anthropic's infrastructure. Two further groups sit beside them. Visualization is handled by matplotlib and seaborn, and math by sympy and mpmath. All nine are present from the start, which matters because the container has no internet access and cannot install other packages at runtime.